A freelancer has been hired to add group video to a fitness coach's Flutter app and wants the smallest set of settings to fill in before trying a first call. The Zoom plugin for Claude, in `anthropics/knowledge-work-plugins`, shows a "minimal shape" for `JoinSessionConfig`, the object a Flutter app builds to join a Zoom Video SDK session. It sets five fields:

```dart
final joinConfig = JoinSessionConfig(
  sessionName: 'my-session',
  token: '<VIDEO_SDK_JWT>',
  userName: 'Mobile User',
  audioOptions: {'connect': true, 'mute': true},
  videoOptions: {'localVideoOn': true},
);
```

`sessionName` names the session, and `token` carries the Video SDK JWT that the backend signed. `userName` holds the user's name, here `'Mobile User'`. The last two, `audioOptions` and `videoOptions`, hold the audio and video settings. With those five in place, the freelancer passes the object to `zoom.joinSession`.